CMS rotates the GUID for datasets on data.cms.gov, yet the catalog at `https://data.cms.gov/data.json` always holds the current release path, according to the REFERENCE-DATA.md of the fraud-detection skill in Anthropic's anthropics/healthcare repository. The guide therefore forbids hardcoded download URLs for these datasets. A title regex finds the dataset, for example one titled `Order and Referring`, and its latest CSV `distribution` gives the file. Sources resolved this way have the kind `cms-catalog`.